`--bare` is a flag that Claude Code 2.1.81 added for scripted `-p` calls. It skips hooks, LSP, plugin sync and skill directory walks, and auto-memory is fully disabled. OAuth and keychain auth are disabled too, so the flag requires `ANTHROPIC_API_KEY` or an `apiKeyHelper` supplied via `--settings`. Version 2.1.83 made the following combination, which the changelog labels the SDK pattern, about 14% faster to the API request:

```
--bare -p
```